Whoever published a Sign in with Claude app (beta) is normally the person whom Anthropic emails with the review result. If all Claude users can now sign in, the Claude Console shows **Active**. If access stays restricted to the app's test users, the status is **Not approved**, and the route to a second review runs through Anthropic support. While the decision is pending, testers are not locked out. That waiting period, skipped when approval comes at once, is labeled **In review**.